After a generated query fails, the Claude Cookbook's Text to SQL guide (September 23, 2024) switches to a repair prompt. That prompt gives Claude the error message and the failed SQL, and asks for an explanation of the changes in `<thought_process>` tags plus corrected SQL in `<sql>` tags. Only the opening attempt uses the RAG (Retrieval Augmented Generation) prompt containing retrieved schema columns. Both paths live in the Python function `generate_prompt_with_self_improvement`, which allows three attempts by default:

```python
final_sql, result = generate_prompt_with_self_improvement(user_query)
```